**What can go inside a system message that lasts only until the next user turn?**

Text and nothing else. In the Claude Messages API, a system message with `clear_at: "next_user_message"` is called turn-scoped (beta, header `mid-conversation-system-clear-at-2026-08-21`). Its `content` is either a string or one or more `text` blocks:

```json
{
  "role": "system",
  "clear_at": "next_user_message",
  "content": [
    { "type": "text", "text": "Answer in one paragraph." },
    { "type": "text", "text": "Name the file you changed." }
  ]
}
```

A `tool_addition` block, a `tool_removal` block or `output_config` on that message each returns a 400 error. When the same step also has to change the available tools or set `output_config`, send that change in a separate `role: "system"` message with no `clear_at` field.